# Troubleshooting: Inspecting a Thread on Google Cloud (Anthropic Managed)

This entry covers the beta Get Session Thread endpoint for Managed Agents, which returns one execution thread of a session, when it is called on Google Cloud (Anthropic managed).

**The request was copied from another platform.** Compare it with the Google Cloud form:

```bash
curl https://claude.googleapis.com/v1/projects/$ANTHROPIC_GOOGLE_CLOUD_PROJECT/locations/global/workspaces/$ANTHROPIC_GOOGLE_CLOUD_WORKSPACE_ID/invoke/v1/sessions/$SESSION_ID/threads/$THREAD_ID \
    -H 'anthropic-version: 2026-10-21' \
    -H 'anthropic-beta: managed-agents-2026-04-01' \
    -H "Authorization: Bearer $(gcloud auth application-default print-access-token)"
```

Check that the host is `claude.googleapis.com`, the location is `global`, the `/invoke` segment precedes `/v1/sessions`, and the token comes from the `gcloud` command.

**The model name is nowhere at the top level.** In the example response it is at `agent.model.id`, with the value `claude-opus-5-5`, beside `effort`, `inference_geo` and `speed`. The rest of `agent` consists of `id` (prefixed `agent_`), `name`, `description`, `system`, `execution_identity`, `mcp_servers`, `skills`, `tools`, `type` and `version`.

**The tool permission setting is hard to locate.** Open `agent.tools`. The example entry, of type `agent_toolset_20260401`, has `configs` and a `default_config` containing `"enabled": true` and `"permission_policy": {"type": "always_ask"}`. The identity setting is separate, under `agent.execution_identity`, where the example's type is `service_account`.

**The parser rejects the cost.** `usage.list_cost.amount` is a string in the example (`"2500"`), paired with a `currency` of `"USD"`. Code that expects a JSON number there needs changing.

**Token or search counts seem to be missing.** Look under `usage`. It holds `input_tokens`, `output_tokens`, `cache_read_input_tokens` and `active_seconds` directly. Cache creation counts are nested in `cache_creation` as `ephemeral_1h_input_tokens` and `ephemeral_5m_input_tokens`, and `server_tool_use` nests `web_fetch_requests` and `web_search_requests`.